**If automatic caching is what's recommended for the Claude API, why would anyone still mark blocks by hand?**

For fine-grained control over what gets cached. Automatic caching, where `cache_control` is a top-level request parameter, targets the last cacheable block in the request. Manual cache control moves `cache_control` onto specific content blocks, so you choose the spot yourself. Stay with automatic unless you need that choice. A manual placement in the TypeScript SDK looks like this, with the marker inside the system text block and nothing at the top level:

```typescript
const response = await client.messages.create({
  model: "claude-opus-5-6",
  max_tokens: 16000,
  system: [
    {
      type: "text",
      text: "You are an expert on this large document...",
      cache_control: { type: "ephemeral" },
    },
  ],
  messages: [{ role: "user", content: "Summarize the key points" }],
});
```